Tomasz, an IT specialist at a furniture retailer, keeps getting a 400 when he uploads his zipped plugin folder for a check. His script attaches an extra form field holding the team's name.

Validate Plugin Marketplace Archive (`POST /v1/organizations/plugin_marketplaces/validate_archive`) takes a form-data body with one field, `archive`. Any other form field, a second archive part, or a part sent without a filename produces a 400. He should send only this:

```bash
-F 'archive=@/path/to/archive'
```

The file is a `.zip` of the plugin marketplace directory, DEFLATE- or STORE-compressed and at most 32 MB; a larger archive gets a 413. The contents may sit at the root or be wrapped in one folder, the layout that a Git host's download produces.

The endpoint is part of the Plugins API, which is for Claude Enterprise organizations only, excluding Claude Platform (Claude Console) organizations and those with HIPAA readiness enabled.